The CEO of a restaurant group has little time before a leadership meeting and asks for a handful of ratios showing how this quarter compares with the last. Her finance lead runs the financial-statements skill from Anthropic's finance plugin, whose key metrics summary template has six rows:

```
KEY METRICS
                              Current    Prior      Change
Revenue growth (%)                                  X.X%
Gross margin (%)              XX.X%      XX.X%      X.X pp
Operating margin (%)          XX.X%      XX.X%      X.X pp
Net margin (%)                XX.X%      XX.X%      X.X pp
OpEx as % of revenue          XX.X%      XX.X%      X.X pp
Effective tax rate (%)        XX.X%      XX.X%      X.X pp
```

Gross margin, operating margin, net margin, OpEx (operating expenses) as a percentage of revenue and effective tax rate each appear for the current and prior period, with the change in percentage points (pp). Revenue growth is the exception, shown only as a percentage in the Change column. An operating margin that went from 12.0% to 13.5% would show a change of 1.5 pp.